Before a marketplace backed by a GitLab project appears in a Claude Team or Enterprise organization, Claude reads that project's default branch and validates its marketplace file; the new marketplace takes its name from the project path. The admin supplies the HTTPS URL (such as `https://gitlab.example.com/platform/claude-plugins`, and nested subgroups work), decides whether to keep Sync automatically on, sets Default access, and clicks "Create." All of this happens under Organization settings > Plugins & skills > "Marketplaces" > "Add," through the beta option called "Sync from GitLab."